**What the demo plugin's Greet Command instructs Claude to do**

The Greet Command, part of the demo plugin in the Claude Agent SDK for Python repository, gives Claude three instructions that apply when the user runs the command. Claude is to greet the user warmly, to explain that the message came from a custom plugin loaded via the Python SDK, and to describe what plugins can be used for. The file `examples/plugins/demo-plugin/commands/greet.md` words the instructions as follows:

```markdown
When the user runs this command, greet them warmly and explain that this message came from a custom plugin loaded via the Python SDK. Tell them that plugins can be used to extend Claude Code with custom commands, agents, skills, and hooks.
```